**Do nulls work the same in Safety Case files and the Safety Cases API?**

*I'm using one model class for both the API response and the files Anthropic writes to our bucket.*

Two fields behave differently. In the Safety Cases API (beta, part of the Compliance API), `transcripts[].user_profile_id` is `null` when no value exists or when the message is more than 28 days old. A Safety Case file drops the `user_profile_id` key entirely when there's no value. The second is `status.reason`: the API always supplies it for a closed Safety Case, whereas a file can have it as `null`. Your shared class therefore has to tolerate a missing `user_profile_id` key, a `null` one, and a `null` `status.reason`.